Gareth runs a small recruitment agency with several mailboxes. He likes the opening email that was drafted for his prospects, but he has not decided about the follow-ups, and he fears that saying yes once will set everything in motion.

The grow-pipeline skill in Anthropic's Small Business plugin requires an explicit yes for each specific send batch. The request for approval has to state four things: how many messages, to whom, on what schedule, and from which account. Until that yes arrives, the outreach stays as drafts.

Approval for message one is not approval for the follow-ups. Those must be confirmed separately or left as drafts. Gareth can therefore release the first message from the account he chooses and decide on the rest of the sequence later.